A Linux administrator added hooks and permission rules to the `managed-settings.json` file that he deploys to agency workstations. Once a tester logged in to Claude Code through the agency's sign-in, those rules stopped having any effect.

This is how the Claude Code command-line tool works with Claude for Government, where it is in early access. Two layers exist. Managed settings are the system-level file or policy placed on each device, and they send users to the gateway sign-in. The organization's settings are set on the **Config** page and arrive through that gateway. After a user signs in, the organization's settings replace the Claude Code policy in the device's managed settings, and that includes hooks and permission rules.

He should not count on device-level hooks or permission rules for signed-in users. The file is still needed, because Claude Code keeps reading its sign-in keys, `forceLoginMethod` and `forceLoginGatewayUrl`.